**The `paths` field in Claude Code rules**

In Claude Code, `paths` is a YAML frontmatter field that scopes a rule to specific files. A rule is a markdown file of instructions kept in `.claude/rules/`. The frontmatter sits between `---` markers at the top of the file, and `paths` lists the glob patterns to match. A rule written this way is called path-scoped, and it applies only while Claude is working with files that match.

```markdown
---
paths:
  - "src/api/**/*.ts"
---

# API Development Rules

- All API endpoints must include input validation
- Use the standard error response format
```